Recovery of a canceled connector review request, in the beta feature sign-up from your connector, consists of waiting and then asking again. The feature shows **Continue with Claude** in a Claude dialog box to people who add your connector. When the cancellation came from a change to your live server's OAuth app that started a review, let the app's review end. After that, request the connector review again.